One set of compaction settings lasts for the whole life of a Claude message thread, so a client should define it once and attach it to each call from the create request onward. Even the token threshold in `trigger` must not vary, because these are fixed fields. On the Claude API, Claude Platform on AWS, and Claude in Microsoft Foundry, the set for beta threshold compaction (automatic summarization) consists of the `compact_20260112` edit plus the headers `message-threads-2026-08-12` and `compact-2026-01-12`.